`event_deltas` is the opt-in parameter for event deltas, the stream-only preview events of Claude Managed Agents (beta). Its spelling depends on the client:

```text
curl:       event_deltas[]
cli:        --event-delta
java, php:  eventDeltas
csharp, go: EventDeltas
```

The server emits deltas on stream connections that set the parameter, whether the connection is session-level or per-thread. They are never written to the session's event history.